A travel planner built in Java receives Claude's itinerary piece by piece as it is generated. The developer tries to parse each piece into an `Itinerary` object and the parsing fails, because each one holds only a fragment of the JSON.

Structured outputs, Claude Platform's way of returning JSON that follows a schema, do work with streaming. The response arrives across stream events, though, so the full response has to be accumulated before it is deserialized.

The Claude Java SDK supplies `MessageAccumulator` for this. First, use it to collect the JSON strings from the stream. Once everything is accumulated, call `MessageAccumulator.message(Class<T>)` with the schema class, in this case `Itinerary.class`. The call converts the accumulated `Message` into a `StructuredMessage`, which automatically deserializes the JSON into the Java class. No hand-written joining and parsing of fragments is required.